The end of updates and the start of a retirement countdown are two different events for a Claude model, and Anthropic labels them differently. When Anthropic supplies a recommended replacement and assigns a retirement date, while the model keeps working without being recommended, the label is Deprecated. When the model simply will receive no more updates, and deprecation might follow in the future, the label that applies is Legacy.